Sending messages to a Claude Managed Agents agent requires a session ID, and obtaining one in PHP means naming an existing agent and an existing environment. The agent is referenced by its ID together with its version number, and the environment by its ID alone. Those references go to `$client->beta->sessions->create()`, in the SDK's beta namespace, whose result carries the `id`. Below, `$agent` and `$environment` come from earlier create calls.

```php
$agentRef = ['type' => 'agent', 'id' => $agent->id, 'version' => $agent->version];

$session = $client->beta->sessions->create(
    agent: $agentRef,
    environmentID: $environment->id,
    asyncTools: ['type' => 'enabled'],
    title: 'Quickstart session',
);
$sessionId = $session->id;
```